**Q: Once StockPilot has a forecast, where does it go, and what happens if confidence is low?**

The `forecasting` skill in Anthropic's StockPilot workshop says to feed `{forecast_qty, confidence, flags}` into the reorder-policy skill without dropping confidence or flags, since they are part of the contract. If `confidence < 0.6`, reorder-policy escalates and does not auto-order.

In the skill's worked example, the task is "Reorder SKU-0091 for next month's promo." The forecaster subagent returns a `forecast_qty` of 2100 with confidence 0.41 and the flag `promo_uplift_uncertain`. Because 0.41 is below 0.6, no purchase order is created. The agent escalates via notify-templates with the flags, recommends the ~2,100 baseline, and notes that promo uplift could be 2-3× and needs a human call.